A developer of a meeting-notes tool changes one string, from `global.anthropic.claude-opus-5-5` to `global.anthropic.claude-opus-5-6`, and Amazon Bedrock starts refusing every call. The credentials and request body are the same as before, and the new ID is spelled correctly.

Data retention is the thing to check. Claude Opus 5.6 is a Covered Model, which means that it requires 30-day retention unless the account qualifies for zero data retention. When retention is turned off and neither Anthropic nor AWS has confirmed the account for zero data retention, Bedrock rejects requests to Claude Opus 5.6.

The fix is in AWS rather than in code. The developer opens the Claude Opus 5.6 card from AWS's Anthropic model cards and follows its instructions to turn on 30-day retention. Prompts and responses are then retained, and the setting applies across the AWS account in each region where it is set.